**What a late system prompt does to earlier thinking**

Adding a system prompt on the third request of a `claude-opus-5-6` conversation changes what comes before the thinking blocks from turns one and two. One possible outcome on the Claude API is a successful response whose `input_transformations` array reports blocks such as `messages.1.content.0` and `messages.3.content.0` with type `thinking_dropped` and reason `prefix_binding_mismatch`. The other is a 400 error saying that the block is bound to a different conversation. With the beta header `thinking-binding-controls-2026-08-01`, you select the first by setting `prefix_mismatch_behavior` to `"drop_block"` and the second with `"error"`.